**Computer use in Claude Code**

Computer use is a Claude Code feature that controls native macOS apps. It differs from Claude Code's Chrome integration, which works in a browser through the Claude in Chrome extension to test web apps, read console logs, fill forms and extract data from pages. Computer use is the option when a task can't be done in a browser.